A student setting up a fresh Linux machine for a video-call class project asks which build tools and language level she needs before the sample will compile. For the Linux Qt example in the partner-built Zoom plugin (anthropics/knowledge-work-plugins), the project is named `VideoSDKQtDemo`, and its CMake file sets those requirements at the top. It needs CMake 3.14 or later and compiles as C++17. Qt is located with `find_package` for the Core and Widgets components, using Qt6 by default, and an equivalent Qt5 line is offered as an alternative. ALSA is found as well, because the example uses it for audio.

```cmake
cmake_minimum_required(VERSION 3.14)
project(VideoSDKQtDemo)

set(CMAKE_CXX_STANDARD 17)

find_package(Qt6 COMPONENTS Core Widgets REQUIRED)
# Or: find_package(Qt5 COMPONENTS Core Widgets REQUIRED)

find_package(ALSA REQUIRED)
```